Resumable Messages on Microsoft Foundry (hosted on Azure) are a Messages API beta covering seven models: Claude Opus 5.5, Claude Opus 5, Claude Opus 4.8, Claude Sonnet 5.6, Claude Sonnet 5.5, Claude Sonnet 5 and Claude Haiku 5.5. With the feature, a long response can pause, return a resumption token, and continue in a later request. The Azure-hosted list has no Claude Fable model and no Claude Mythos model. Claude Opus 5.6 is also absent, even though Claude Sonnet 5.6 is present.